**Moving forward again after a rollback**

You reverted an organization-owned Claude Enterprise plugin to an older version, and a fixed build has now been uploaded through the Plugins API. Members will not get it automatically, because the revert pinned the plugin, and pinning cannot be reversed. Promote the fix with the same request you used to go back, this time with `served_version_id` naming the newer version:

```
POST /v1/organizations/plugins/{plugin_id}
```

The plugin is pinned again to that version, and `served_version_pinned` remains `true`.